An engineering team runs a code-maintenance bot on Claude Managed Agents. They want an activity log that separates actions taken with the platform's own tools from calls to their issue tracker's MCP server, and that shows whether each call was permitted.

The session's events already draw that line. `agent.tool_use` means that the agent used a built-in tool from `agent_toolset_20260401`, and the outcome arrives as `agent.tool_result`. `agent.mcp_tool_use` means that the agent used an MCP tool, and the outcome arrives as `agent.mcp_tool_result`.

Both use events carry `evaluated_permission`, whose value is `allow`, `ask` or `deny`. They usually carry an `evaluation` field too, so the logger should cope with events where it is missing. The log can take its "kind" column from the event type and its "permission" column from `evaluated_permission`.